**Q: A colleague told me the text rubric on a deployment has no required structure and that markdown is fine. Does that match what `anthropic_beta_deployments` exposes?**

It does. In the `anthropic_beta_deployments` data source of the Anthropic Terraform provider, `items.initial_events.user_define_outcome.rubric.text.content` is a read-only string holding the rubric content, the criteria for how to grade the outcome. That content can be plain text or markdown, and the grader treats it as freeform text in either case.

This attribute applies to rubrics given as text. A rubric can instead be a file reference, in which case the relevant attribute is `rubric.file.file_id`, the ID of the rubric file.